# Checklist for administrators: Claude Desktop on 3P behind an LLM gateway

Work through these points on a test device before exporting the configuration to your fleet of Claude Desktop on third-party (3P) installations.

1. **Watch how the gateway answers `/v1/models`.** While model discovery is on, the app calls this endpoint. An error answer makes the app fall back at once to `inferenceModels`, its explicit model list. A request that is accepted and never answered holds up the model list at launch: as long as 30 seconds on Claude Desktop 19.56994.0 or later, and as long as 10 seconds on versions before that.

2. **Map your routing aliases.** For each alias under which the gateway serves a Claude model, create an `inferenceModels` entry and set its `behavesAs` to the real model's ID, such as `claude-sonnet-5`. Confirm that devices run Claude Desktop 4.29.0 or later, which this requires. For aliases without a model version, sessions assume the mapped model's context window, and users see that model's **Effort** control.

3. **Know what Auto mode sends.** Auto mode relies on a safety check that reviews Claude's actions and blocks ones it considers risky. The default is for sessions to ask your gateway's upstream model provider to do the review. Both your gateway and that provider receive a description of the session with every such request, with details like a user name and folder paths. Test the Auto mode checks on the same device.

4. **Act on end-date reports.** Users may see a message stating when Auto mode's built-in safety check ends. They can carry on working, but preparing the gateway and devices before the check ends is your job.